**Subagents in Claude Code: what they are and why they exist**

Anthropic published "How and when to use subagents in Claude Code" on April 7, 2026. The article is a practical guide to when subagents help, how to direct them, and when their overhead isn't worth it.

Its starting point is a problem with long sessions. Claude Code handles complex, multi-step projects well, the guide says, but every file read, every tangent explored and every half-finished thought stays in the context window. That accumulated weight slows responses and drives up token costs. Subagents address the problem by taking side tasks out of the main session.

A subagent is an isolated Claude instance with a context window of its own. It works independently to read files, explore code or make changes, and once the task is complete it returns only the relevant results to the main conversation. The guide likens subagents to the browser tabs of a Claude Code session: "a place to chase a tangent without losing the main thread."

Three properties define how they run. Each subagent starts fresh, carrying neither the history of the conversation nor any invoked skills. Several can run in parallel. Permissions can also differ from one to the next, so a research subagent might have read-only access while an implementation subagent gets full editing capabilities.

Claude Code includes several built-in subagent types, among them these three:

- **General-purpose agents** handle complex multi-step tasks.
- **Plan agents** research codebases before presenting implementation strategies.
- **Explore agents** are optimized for fast, read-only code search.